Code that may be handed either kind of admin credential for a Claude organization, a stored Admin API key or a short-lived `org:admin` access token, can authenticate both in one way. It puts the word `Bearer` before the credential and sends the result in this header:

```
Authorization: Bearer <credential>
```

When the credential is an Admin API key, sending it in the `x-api-key` header works as well.